**How large should a close-up image be?**

It should fit inside your usual screenshot dimensions, with its aspect ratio preserved. The capture itself must be taken at full resolution and cover only the area Claude asked for. That is what makes status-bar text, button labels and dense UI legible after a downscaled full screenshot has lost them. These rules describe the `zoom` member of the Claude API computer use toolset (`computer_toolset_20260801`), whose input names the area by its top-left and bottom-right corners as `[x0, y0, x1, y1]`:

```json
{ "region": [0, 0, 300, 40] }
```